The label 'Unknown skill' in a Claude Enterprise skill usage report marks the literal 'unknown' bucket row, and the text is fixed. Other readable labels come from real names: skills shared with the organization get one, as do skills shipped in the organization's own plugins through its plugin marketplaces or its library, with the 'plugin:' prefix dropped. All of these labels arrive in `skill_display_name`, a nullable field of the beta Get Skill Usage response at `/v1/organizations/analytics/skills`. A skill or plugin whose name can no longer be found gets null there.